In a pair-programming tool, a long session mixes quick questions with the occasional hard refactor. The developer has been starting a second conversation for the hard turns, worried that turning up the model's thoroughness midway would throw away the prompt cache built for the session.

Per-message effort removes the need for that workaround. Effort is the parameter that controls how many tokens Claude spends on a response. A per-message `output_config` changes the level partway through a conversation and keeps the prompt cache intact, so easy turns can run lower and hard ones higher.

Claude Fable 5.1 and Claude Opus 5.5 support this. Claude Sonnet 5.6, Claude Haiku 5.5 and Claude Opus 5 support it on supported platforms. On Claude Haiku 5.5 and Claude Opus 5, a per-message change combined with `thinking: {"type": "disabled"}` returns a 400 error, so those conversations should use adaptive thinking.